**Claude responded with a `str_replace` tool call, but my file on disk hasn't changed. Shouldn't it have?**

Not yet. A `str_replace` command from the text editor tool is a request, and your application makes the edit. Extract three values from Claude's tool use request: the file path (`path`), the old text (`old_str`) and the new text (`new_str`). Perform the replacement in the file, bearing in mind that `old_str` has to match exactly, whitespace and indentation included. Then return the results to Claude through the Messages API. Stopping after the write leaves out the last stage of the workflow: once it has examined and edited the files, a supported model such as `claude-opus-5-6` provides a complete explanation of what it found and what changes it made.